Claude Tag in Slack gives the people in a Slack channel a way to tag Claude into a problem and hand it work. Two conditions apply. A Claude organization Owner has to set the feature up first, and Claude has to have been added to the channel where the tagging happens. The feature is available on Team and Enterprise plans.